Late on a Friday, Jun hits his Max plan's usage limit while chatting with Claude Code in his terminal about a stubborn bug. He remembers an untouched $100 balance in the Claude Console and expects it to keep the session going.

That balance is the monthly API credit included with Max, Ultra, and Team plans, and it exists for building your own apps and agents on the Claude Platform. It doesn't cover interactive Claude Code in the terminal, IDE, desktop, or web, and it doesn't pay for extra usage after a plan's limits are reached. It also leaves the usage limits in Claude, Claude Code, and Claude Cowork unchanged. Jun can spend it on the Claude API (the Messages API and Message Batches API), the Playground in the Claude Console, Claude Managed Agents, or the Claude Agent SDK.